**Q: Do I have to strip server tools, MCP and the advisor out of a request before Claude's async tools will work?**

No, they can stay, with limits. On the Claude Messages API, server tools, the MCP connector and programmatic tool calling are supported in a request with async tools, but their own calls can't be async.

The advisor tool is supported too, with a condition on its `model`. That model must support async tools if the request has any one of these: the wait tool, a running result (sent while a call is in progress) or a late result (delivered later in the conversation). When it doesn't, the request returns a 400 error. Declaring the wait tool is enough to trigger the requirement, even before any async result exists.